**Comparing the three documents in a job-post-builder hiring packet**

In the repository anthropics/knowledge-work-plugins on GitHub, Anthropic's Small Business plugin contains the job-post-builder skill. The skill's worked example illustrates its expected output with an imaginary Senior Product Manager hire, and that output consists of three Word files, each shaped by its own reference file.

| Document | Sample file | Reference file |
|---|---|---|
| Job post | `Senior-PM-Job-Post.docx` | `job-post-structure.md` |
| Interview guide | `Senior-PM-Interview-Guide.docx` | `interview-guide-structure.md` |
| Offer letter | `Senior-PM-Offer-Letter.docx` | `offer-letter-template.md` |

The job post is defined by section and length. Its seven parts are an opening hook on why the role exists now, About the company (3–4 sentences), About the role (success 12 months in), What you'll do (5–6 bullets that start with action verbs), What we're looking for (required versus preferred qualifications), Compensation, and a single-sentence How to apply. The whole post aims for 500–650 words.

The interview guide is organized around the interview stages. It opens with a one-paragraph role summary that reminds interviewers what they are assessing, followed by a stage map of each stage, interviewer and competency. A section for every stage comes next, then a scoring rubric and a debrief guide.

The offer letter is a template filled in only where data exists. `[JOB TITLE]` holds Senior Product Manager, and `[ANNUAL SALARY]` holds the salary range with a note to confirm the exact figure with HR before sending. Three placeholders stay blank: `[CANDIDATE FULL NAME]`, `[PROPOSED START DATE]` and `[OFFER EXPIRATION DATE]`. The letter also carries an at-will clause and a legal review disclaimer.